During a pilot move of Claude Desktop from a cloud provider to Claude Enterprise, Ingrid, an endpoint administrator, sees that not one desktop extension arrived on any test laptop, although chats and projects did. A total absence points to an organization setting or the configuration.

The migration brings over no desktop extensions when any of these holds:

* Desktop extensions are off for the organization.
* The Claude Enterprise configuration sets `isDesktopExtensionEnabled` to `false`.
* It sets `isDesktopExtensionSignatureRequired` to `true`.
* It sets `developerModeEnabled` to `false`.

One condition is enough to exclude every extension. Ingrid checks the organization setting and those three keys before changing the configuration on the rest of the fleet. Even when none applies, extensions from the extension directory and those with `"type": "uv"` under `server` in `manifest.json` don't migrate.